# Worked Example: One Session on a Different Model

A team using Claude Managed Agents (beta) has a saved agent, `agent_abc123`, whose `model` was set at creation to this Python value:

```python
{"id": "claude-opus-5-6", "effort": "high"}
```

Their usual sessions pass `agent="agent_abc123"` to `client.beta.sessions.create`, which picks up the latest version. When they want a fixed version they pass `{"type": "agent", "id": "agent_abc123", "version": 3}`. Today they want to try Claude Opus 5.5 in a single session, so they use the third form, `agent_with_overrides`.

**First attempt.**

```python
agent = {
    "type": "agent_with_overrides",
    "id": "agent_abc123",
    "model": {"id": "claude-opus-5-5"},
}
```

This session would run at Claude Opus 5.5's default effort level. The agent's `high` setting does not follow into a per-session `model` override.

**Second attempt.** The team states the effort explicitly and also pins the geography.

```python
agent = {
    "type": "agent_with_overrides",
    "id": "agent_abc123",
    "version": 3,
    "model": {
        "id": "claude-opus-5-5",
        "effort": {"type": "high"},
        "inference_geo": "us",
    },
}
```

Now `effort` in the override sets the session's level. The string `"high"` would also be accepted in place of `{"type": "high"}`, and the other levels are `low`, `medium`, `xhigh` and `max`. The `inference_geo` field, which determines the geography serving model requests, is applied in an override as well as on the agent; its other value is `"global"`.

Only this session sees the change. The same object could also override `system`, `tools`, `mcp_servers` or `skills`, and `version` is optional in it.